A host that was taken off an MCP tunnel in Claude Enterprise to respect the three-client maximum, or to clear the way for early removal of the old install, doesn't stay off. It returns during the certificate option change if the new install has passed the setup page's tool call test. When you add it, the install to use as its first host is the second install.